**Hi! One of the values under our Claude project tag key was archived, and I figured adding it again through the API would bring it back. Is that how it works?**

It isn't. In the Claude beta API, adding a value that is already on a tag key's list returns that value unchanged, and an archived value stays archived. For that reason, check `archived_at` in the response after every add.

Adding and listing use the same path. The `GET` returns the key's values ordered by their lower-case form, and the `POST` adds one:

```
GET  /v1/organizations/apps/project_tag_keys/{project_tag_key_id}/values
POST /v1/organizations/apps/project_tag_keys/{project_tag_key_id}/values
```